A backend developer has posted several related changes, and the colleague assigned to look them over has never worked in that part of the codebase. She needs a way to bring him up to speed.

The Claude Code team sometimes has Claude build a review brief for this, according to Kevin Martin's December 16, 2026 claude.com article. A review brief is an artifact (anything Claude makes for you) that explains a batch of changes posted for review. It introduces those changes from first principles, because the reviewer often has little or no context.

The brief is tied to that one batch. Once the batch merges, the artifact is discarded. The team counts it among its ephemeral artifacts, which support one moment, get no upkeep, and end when someone has acted on them.